**`allowedMcpServers` and `deniedMcpServers` in Claude Code**

`allowedMcpServers` in Claude Code governs only the MCP (Model Context Protocol) servers that users add themselves. It does not govern managed servers, meaning the ones an organization provides to every user through the `managedMcpServers` managed setting. A different setting handles those: to keep a managed server off, use `deniedMcpServers`.